A game studio's developers clone many repositories and install many plugins, and some of these bring hooks, which are handlers that run at events such as a tool call. Builds behave differently from desk to desk, and Oksana, who administers Claude Desktop there, wants those hooks stopped.

`allowManagedHooksOnly` fits her goal. Claude Desktop v20.24353.0 (2027-01-05) added it to Setup for third-party (3P) deployments. Setting it to `true` stops hooks from repositories, users, skills, and every plugin.

Oksana should check three things first. "Every plugin" includes the studio's own, so the hooks in its in-house plugins stop too. The setting also turns off `/goal`. And where a device has Claude Code managed settings, sessions follow those instead of this Setup value.